To judge distance from production-ready, an agent team can check whether inputs stay identical when a test case is rerun a week later, whether realistic data is readable without touching prod, and whether moving from eval to production alters the agent. It can also check who can launch a full eval, whether a failed case's transcript and agent version are retrievable, whether an approved deployment place has a reviewed network policy, whether experts know their test case count and deadline, whether security requirements are written down, and how much agent traffic live systems can handle. The questions come from Anthropic's "Don't let infrastructure slow down your agent build."